On the Amazon side there are three ways to reach Claude with a plain JSON schema and get a response that follows it: Amazon Bedrock, Amazon Bedrock (bedrock-runtime) and Claude Platform on AWS. Google Cloud adds two, since Claude Models on Google Cloud come in Anthropic managed and Google managed forms. Microsoft Foundry and the Claude API complete the set. On all seven the status is stable, and the feature is structured outputs with a raw JSON schema.